**Plugin Management: a plugin for working on plugins**

Plugin Management is a plugin in the Claude marketplace, listed at claude.com/marketplace/plugins/cowork-plugin-management. Its subject is other plugins. It exists so that an organization can create, customize and manage plugins that are tailored to its own tools and workflows.

The marketplace listing names three kinds of work that the plugin supports. Users can configure MCP servers. They can adjust how a plugin behaves. They can also adapt templates so that those templates match the way their team works. All three activities serve the same purpose, which is fitting a plugin to one particular organization.

Two skills come with Plugin Management, and their identifiers are `cowork-plugin-customizer` and `create-cowork-plugin`. The names mark a division of labor. The first is about customizing a plugin for a specific organization, and the second is about creating a new plugin. These correspond to two of the three verbs in the plugin's own description, "Create, customize, and manage plugins tailored to your organization's tools and workflows."

A reader scanning the marketplace can therefore identify Plugin Management by four details: the URL slug `cowork-plugin-management`, the focus on organization-specific plugins, the mention of MCP server configuration, and the pair of included skills.